Tomás, a data engineer on Linux, has rules telling Claude Code which files it may edit, several written with asterisks in the middle. Shell commands Claude runs don't seem to follow them, and he wants to know which rules are at fault.

Running `/sandbox` in a Claude Code session and opening the **Config** tab answers that. Claude Code adds `Edit` permission rules from settings to the sandbox's write lists, but on Linux and WSL2 any wildcard other than a trailing `/**` doesn't work for sandboxed commands, and the tab warns about `Edit` rules that contain one. For each flagged rule, Tomás lists the paths it should cover, or the directory holding them, in the sandbox settings: `sandbox.filesystem.allowWrite` when the rule allows edits, and `sandbox.filesystem.denyWrite` when it denies them.